`smoke_test.py` is a diagnostic script used by the m5-onboard skill, the M5Stack provisioning skill in the cwc-makers plugin. It checks four things on a device: I2C, the LCD, the speaker and the buttons. The skill's decision tree points to it in two situations. One is a flashed device on which something feels broken, and the other is a user asking what is on the bus or what the device can do.